**The argument of AirOps' Code w/ Claude 2026 session**

AirOps' session at Code w/ Claude 2026, "How AirOps chases friction to build AI products with Claude," has a description that opens with the claim that "Claude solved execution." It then argues that shipping agents into a specialized professional workflow like content marketing surfaces two harder problems. The first is making agents fit the workflow marketers already run. The second is engineering a harness, meaning the system built around the model to run the agent, that clears the enterprise quality bar.